The lawyer for a small furniture design studio has two letters to deal with in one week. A competitor is selling a copy of the studio's chair, and the owner wants a written demand that it stop. Meanwhile, another company has sent the studio a demand of its own over a logo.

Both jobs fall to the `cease-desist` skill in IP Legal, an intellectual property plugin listed in the Claude marketplace. The skill has two modes. In send mode it drafts a cease-and-desist letter, a demand that an infringer stop. That suits the copied chair, because the skill is meant for asserting rights against an infringer with a demand letter calibrated to the user's enforcement posture. In receive mode it triages a cease-and-desist letter that the user has received, which is the mode the lawyer picks for the logo complaint.